A backend developer for a travel site keeps the Claude model name in a JSON template that every request shares. His company is adding Claude through the Google-managed option on Google Cloud, and he must work out how that template carries over.

On Google Cloud (Google managed), the model ID belongs in the URL. A Messages API request (the beta Create a Message endpoint) goes to `aiplatform.googleapis.com`, with the project ID in the path and the model ID directly before `:rawPredict`. Anthropic's example body for this platform has no `model` field.

```bash
curl https://aiplatform.googleapis.com/v1/projects/$ANTHROPIC_VERTEX_PROJECT_ID/locations/global/publishers/anthropic/models/claude-opus-5-5:rawPredict \
    -H 'Content-Type: application/json' \
    -H "Authorization: Bearer $(gcloud auth application-default print-access-token)" \
    --max-time 600 \
    -d '{"anthropic_version": "2026-10-21", "max_tokens": 1024,
         "messages": [{"role": "user", "content": "Hello, world"}]}'
```

For this route he removes `model` from the template and has his code insert `claude-opus-5-5` into the URL after `publishers/anthropic/models/`.